**Q: How long should my client sleep after the Claude Tag API says "too many requests"? I was going to hardcode five seconds.**

Read the delay from the response instead. After any `429`, take the `retry-after` header, which gives a number of seconds, wait that long, and send the request again.

A `429` has two possible origins. One is your organization's own budgets in the Claude Tag API: reads refill at 2 per second after a burst of 120, and changes at 1 per second after a burst of 60. The other is Slack, whose rate limits can produce a `429` on a request to set up a channel. The handling is identical in both cases. The API is in beta and available to Claude Enterprise organizations only.